**Where is `fallbacks` off limits? I'm auditing every place our code calls Claude.**

Look for three spots when rolling out the server-side fallback beta on the Claude API.

First, SDK clients configured for client-side fallback: combining that with `fallbacks` makes the SDK raise an error, so send these requests through a client that has no middleware. Second, batch processing, which doesn't accept the field. Third, token counting, which doesn't accept it either. To size a request that may run on several models, count tokens separately with each model's ID.

If a shared helper adds `fallbacks` to every request body, exclude the batch and token counting paths from it.